# Data Controls for Claude on Google Cloud's Agent Platform

The Claude API includes a beta pair of organization endpoints for managing the data controls of a Google-managed project, meaning a Google Cloud project used with Claude on Google Cloud's Agent Platform. Both operations use one path, and the HTTP method decides what happens:

```
GET  /v1/organizations/providers/google/projects/{project_number}/data_controls
POST /v1/organizations/providers/google/projects/{project_number}/data_controls
```

The GET operation, named Get Google-Managed Project Data Controls, reports the project's encryption keys and storage buckets together with the status of each region. The POST operation, named Update Google-Managed Project Data Controls, switches a control on or off, or replaces the key or bucket assigned to a region. Any control or region that the update request omits remains unchanged.

Two controls sit behind these endpoints. The first is the customer-managed encryption key control, abbreviated CMEK and typed as `BetaGoogleManagedProjectCMEKControl`. It is either disabled or enabled, and it refers to the key in the customer's own Google Cloud KMS that is set for each region. The project's requests fall under it when they name no user profile, or when the user profile they name has no key of its own for the project.

The second is the customer-owned storage control, typed as `BetaGoogleManagedProjectStorageControl`, which is likewise disabled or enabled. It refers to the customer's Cloud Storage bucket that is set for each region. Its scope follows the same pattern as the key control: it applies to the project's requests that name no user profile, and to those naming a user profile that lacks its own bucket for the project.